# Design note: what an artifact dashboard cannot take from the Compliance API feed

A dashboard built on the Compliance API endpoint `GET /v1/compliance/activities` can show artifact exports and connector shares. Three limits in the activity records shape its columns.

**No names for exports.** The `claude_artifact_exported` activity points to the artifact through `claude_artifact_id`, its tagged ID. The artifact's title is not recorded, and neither is the file name or the content. An export table filled only from the feed should therefore display the ID and omit title and file name columns.

**A count of calls, without the calls.** Live sharing is the feature through which a member shares a connector (an MCP server) on an artifact. Turning it on writes `claude_artifact_connector_share_created`, which holds `claude_artifact_id`, the connector's tagged ID in `mcp_server_id`, and `approved_call_count`. That number says how many distinct connector calls the member approved. Which calls they were is not part of the record, so the dashboard shows a number and offers no list behind it.

**No reliable "active" status.** It is tempting to mark a share active until a `claude_artifact_connector_share_revoked` activity arrives. That rule gives wrong results, because a share can cease to work, temporarily or permanently, without such a record. This happens, for example, when an administrator switches Live sharing off, when the member removes the connector or the member's account is removed, when the sharing member loses direct access to the artifact or has not opened it for a long time, and when the artifact is deleted. The deletion case can be picked up separately from `claude_published_artifact_deleted`. The status column should read "no revocation recorded" rather than "active".